A portfolio manager wants a quick read on options for a stock he holds, but he has no particular contract in mind. He has not chosen a strike, a maturity, or even whether he cares about calls or puts.

He can still run `/analyze-option-vol`, a command in the LSEG Financial Analytics Plugin in Anthropic's anthropics/financial-services repository. The underlying asset is its only required input. The other three inputs are optional and have defaults:

- Strike price defaults to ATM (at the money).
- Expiry date or tenor defaults to 3M (three months).
- Call or put defaults to both.

If he supplies only the underlying, for example "VOD.L@RIC", the analysis uses an at-the-money strike, a three-month tenor, and both calls and puts. He can give a specific strike, an expiry or one side whenever he wants something other than those defaults.